**Troubleshooting: Claude requests on Amazon Bedrock aren't attributed to an end customer**

**Symptom:** Your application passes user profile IDs, which identify the end customer behind each Claude request, yet Bedrock traffic isn't attributed. You may see no error at all.

**Check where the ID travels.** Amazon Bedrock ignores the `anthropic-user-profile-id` header. If the header is the only place where the ID appears, the request goes unattributed, and you shouldn't count on an error to warn you. The SDK client for the Claude API writes the ID to that header, so it is the wrong client for Bedrock. The ID belongs in the request body.

**Check the position in the body.** An `InvokeModel` call needs `user_profile_id` as a top-level field. A `Converse` call needs it inside the `additionalModelRequestFields` object of the body.

**Check the SDK version.** On `bedrock-runtime`, the latest version of the SDK client (`AnthropicBedrock`, or its counterpart such as `BedrockBackend` in Java or `Bedrock\Client` in PHP) accepts the ID just as the `bedrock-mantle` client does. An older version leaves the request unattributed unless you add the ID on your own. Some models need an earlier SDK version, so confirm that yours isn't among them before upgrading.

**Check whether the request can carry an ID at all.** Batch inference jobs should not include one, and neither should requests to Claude Opus 4.1, where including it can produce a `400`. Requests sent without the ID are not attributed to any end customer. All other models accept the ID.